Anthropic's brief-section-drafter skill, in the claude-for-legal repository, sets a rule for citations whose underlying text is unavailable during a cite-check. Claude is told to say "could not check" and never "confirmed." The skill's reasoning is that a false positive, meaning a report that "this cite is fine" when the cited material could not actually be read, is worse than reporting "couldn't check this one."